**Q: Our Claude Desktop installs go through a gateway, and I want single sign-on against our identity provider. Which fields do I fill in?**

Set `inferenceGatewayOidc`, the object-typed MDM key (for plist or registry deployment) that describes the gateway's SSO identity provider over OIDC. Claude Desktop v1.6889.0 added it on 2026-05-08. For local-file or bootstrap remote configuration, the JSON equivalent is `inference.credential.oidc`:

```json
{
  "inference": {
    "credential": {
      "oidc": {
        "issuer": "<string>",
        "authorizationUrl": "<string>",
        "tokenUrl": "<string>",
        "clientId": "<string>",
        "scopes": "<string>",
        "redirectPort": "<integer>",
        "bearerTokenType": "<id_token|access_token>",
        "appendOfflineAccess": "<boolean>"
      }
    }
  }
}
```

Mind the types: `scopes` is a string rather than an array, `redirectPort` is an integer, `appendOfflineAccess` is a boolean, and `bearerTokenType` is either `id_token` or `access_token`.